**Q: I've answered all the interview questions for the product-legal plugin and the profile has been written. What else happens before the session wraps up?**

The cold-start-interview skill in Anthropic's claude-for-legal repository gives Claude five numbered closing steps:

1. Show the calibration table, learned from your past reviews, and ask whether it matches your sense of what blocks a launch and what doesn't.
2. Prompt you to connect a research tool for verifying citations.
3. Propose a first pass on this week's launch calendar.
4. Offer the launch-watcher agent, which watches the launch tracker and flags items that look likely to need review.
5. Explain where the configuration file is and how to change it.